**Filter tool events before confirming them in Claude Managed Agents**

An approval handler that answers every tool-use event will hit 400 errors, because the API accepts a confirmation only for an event whose `evaluated_permission` field is `"ask"`. Events with any other value are rejected, among them calls that the server denied while evaluating under the `auto` policy. Replying `allow` to one of those does not reverse the server's decision. Check for `"ask"` first, and only then send the `user.tool_confirmation` event.